With an eval available to judge the results of its Claude API calls, a project does not apply several cost levers in one go. Suppose a team wants to lower effort and also try a different model. It makes one of those changes, measures it against the eval, keeps or reverts it, and only then tries the other. This one-change-at-a-time loop is called a hillclimb.